Five enrolled child organizations mean five verifications of the Access Transparency transparency log (beta), each with its own state, although the parent can read all five logs with one key. Combining them causes failures. If the parent runs `axt-verify events FILE` on an export spanning several children, every event whose `organization_uuid` differs from the UUID passed with `--org` fails. The remedy in `axt-verify`, Anthropic's open-source verifier, is to split the export by organization first and then verify each part with that child's own `--org` value.